Rosa runs support for an electronics retailer. Her chat assistant looks up a customer's purchases and then tries to work out why a device fails, and the troubleshooting suffers after each lookup. Anthropic uses a matching illustration in "Building multi-agent systems: When and how to use them" to explain context protection. In the single-agent version, a customer support agent has to reason about the technical issue while carrying 2000+ tokens of irrelevant order history, which dilutes attention and reduces response quality. In the multi-agent version, a separate order lookup agent processes the full order history and extracts a summary. The main agent then receives only the 50-100 tokens it actually needs, such as the order's status and purchase date, and its context stays focused on the diagnosis.